**Metrics plan: counting Claude API refusals on an operations dashboard**

This plan covers a research agent on `claude-sonnet-5-6` that delegates to subagents, streams its replies, and sends offline work through batches. A refusal here means a safety classifier's decline, marked by `stop_reason: "refusal"`.

**Panel 1: refusals, separate from errors.** The error panel holds 400s from input or copyright validation, 429s for rate limits, 529s for overload, and 500s for server errors. No fallback to another model follows any of those. A classifier's refusal is the only trigger, so the fallback rate is measured against refusals. A gap between the two counts can be normal, because server-side fallback skips refusals in an excluded category.

**Panel 2: refusals per request.** A single user turn may yield a refusal from the agent and more from its subagents. The counter therefore increments per request, the same unit that the retry budget uses.

**Panel 3: rate limit usage.** Refused requests are included. They count against rate limits whether the refusal arrived up front, with empty `content`, or midway, with incomplete blocks that the client discards. For streamed calls, the collector reads `stop_reason` and `stop_details` from the `delta` of the `message_delta` event.

**Panel 4: batch outcomes.** Grouping by `result.type` alone hides refusals, since a refused request is reported as `"succeeded"`. The collector opens each succeeded result's message, looks for `stop_reason: "refusal"`, and records its `stop_details`, which is the same object that a direct request returns.